Each morning, someone at a ski resort pastes the day's lift closures into the prompt of a Claude support chat, and by lunchtime the text is out of date. Guests also ask the chat to move their lesson times, which pasted text cannot do.

Client-side tool use fits both problems. It lets Claude retrieve information dynamically and take actions, with the resort's own application doing the work. The first step is to list the external tools or APIs the prompt should use, here a lift-status feed and the lesson-booking system. Each entry then becomes a tool definition with a `name`, a `description` and an `input_schema`, passed in the `tools` parameter of `messages.create` in the Anthropic Python SDK. A short list is enough to begin: Anthropic's car insurance support example, built on `claude-opus-5-6`, starts with a single tool that calculates quotes.